The `offline_access` scope value has an effect that your users can see. When a Sign in with Claude (beta) app includes it in the `scope` of the Step 1 authorization request, the approval page asks the user to let the app keep this access without signing in again. The value is one of two requirements for a refresh token, which gets the app new ID tokens later. The other is the **Offline access** setting on the app's **Permissions** tab.